A developer reviewing Claude API spend may be asked questions midway: what outcome check the project has, or whether a paid baseline run is approved. Such pauses happen in two situations, namely missing context for a lever and a step that costs real money. They are intended behavior of `/claude-api cost-optimize`, which is built for back-and-forth with the user instead of a single pass. The `prompt-audit` subcommand, which reviews the prompt surface alone, is not interactive in this way.